**Upgrading Ruby code that uses `Vertex::Client` or `Bedrock::Client`**

Ruby code that refers to `Vertex::Client` or `Bedrock::Client` was written for an Anthropic Ruby SDK release older than 0.1.0-beta.7. On 2025-05-15 that beta renamed both classes, and it was the release's one breaking change. The replacement for `Vertex::Client` is `VertexClient`, and the replacement for `Bedrock::Client` is `BedrockClient`.